# How to expose events from an MCP server with MCP Events

These steps are for the author of a Model Context Protocol (MCP) server who wants clients to subscribe to upstream activity through the MCP Events extension, which is in Beta. The running example is an incident-tracking server.

**1. Confirm that notifications can't do the job.** `notifications/resources/updated` and the `list_changed` notifications tell a client that a URI or a list changed and nothing more. They accept no subscription arguments and carry no payload, so "a P1 incident was created for service X" is beyond them. That message needs Events.

**2. Advertise the extension.** Add `io.modelcontextprotocol/events` to the capabilities that the server reports through `server/discover`. A client may declare the same identifier in its per-request capabilities, though it is not obliged to.

**3. Describe each event type.** Clients find out what is on offer by calling `events/list`. Every entry needs four things:

| Field | Purpose |
| - | - |
| `name` | Identifies the event type |
| `inputSchema` | Describes the subscription arguments, such as a service and a priority |
| `payloadSchema` | Describes the data that each event delivers |
| `delivery` | Lists the supported delivery modes |

**4. Choose delivery modes per event type.** The options are poll, push and webhook. No mode is mandatory, and any non-empty subset is valid. Base the choice on the deployment: a serverless server can't hold a connection for each subscriber, a client behind NAT can't receive a callback, and a cost-sensitive client shouldn't poll. The client SDK then picks a listed mode that it can use.

**5. If the server is remote, consider webhook.** In that mode, a client calls `events/subscribe` with an `https` callback URL, and the server POSTs signed events there under a renewable TTL (time to live). It also serves clients that can't keep a connection open.